**Agent update: the part of a web setting fix that covers new sessions**

An agent update belongs in the recovery whenever a Claude Managed Agents (beta) session emits `session.error` because a `web_search` or `web_fetch` setting is no longer valid. Updating the session's tools repairs the session at hand, which resumes once it receives a new `user.message`. Updating the agent serves a separate purpose: sessions created afterward start with the corrected configuration. Apply the same correction in both places.